**Q: Where do my Claude Code cloud sessions show up once I've started them?**

Open claude.ai/code in a browser and look at the sidebar, which lists them. A cloud session is a Claude Code session that runs on cloud infrastructure and keeps going after you close your laptop, and the sidebar is where you find it again.

Four kinds of session management are available from there: reviewing the changes Claude made, sharing a session with teammates, archiving work that's finished, and deleting sessions. One exception applies to sharing: a session that has been connected to a folder on your own computer can't be shared, even after you disconnect that computer.